**The runbook's warning on version drift**

The Contact Center Web 5-Minute Preflight Runbook in the partner-built Zoom plugin (Anthropic's knowledge-work-plugins repository) carries a warning about naming: "SDK/API names can drift by version; validate current names against docs/raw-docs before release." The references that it lists for Zoom Contact Center on the web are the official pages https://developers.zoom.us/docs/contact-center/web/ and https://developers.zoom.us/docs/contact-center/web/sdk-reference/, plus the raw docs path `raw-docs/developers.zoom.us/docs/contact-center/web/` in the repository.